**Claude Code under a host program: changes in version 2.1.323**

Claude Code does not always run as an interactive terminal session. It can be run with `claude -p`, driven through the SDK, started by another program, or run on a self-hosted runner. Version 2.1.323 adjusted several signals that pass between Claude Code and the software around it.

The first concerns long hooks. A host such as Claude Desktop could end a turn as hung while hooks ran for a long time. In `claude -p` and SDK sessions, Claude Code 2.1.323 sends a progress heartbeat every 30 seconds while hooks run long, so that the host won't end the turn. The benefit arrives once the host includes this version.

A second change affects the hint shown on exit. A program that starts Claude Code can set `CLAUDE_CODE_RESUME_HINT_COMMAND`, and the exit hint then names that program's own resume command.

Exit codes are a third kind of signal. For self-hosted runners, an on-demand runner whose work order was superseded exits with code 1 in 2.1.323. This was a reversion, since versions 2.1.321 and 2.1.322 had changed the code to 0. Any script that inspects that code sees different values depending on the version installed.

Finally, sessions can message one another, and two limits on that traffic rose. Each of a user's sessions on the same machine can send the others 100,000 messages without a prompt from the user, up from about 20. A Claude Desktop Code tab session can send 100,000 messages to the user's other sessions before it waits for the user to type again, up from 20.